An organization that wants to judge how mature its handling of legacy code is can place itself on a four-level scale. The lowest level is Ad hoc, the second is Planned, the third is Systematic and the highest is Optimized. This scale is the example modernization maturity model that Anthropic offers in "Getting started with code modernization," which is Chapter 07 of its code modernization playbook on claude.com.